At the end of each quarter, a retail analyst named Dana pastes 20 pages of sales records directly beneath a short request asking Claude to analyze them. Nothing marks the point where her request stops and the figures start.

Without clear boundaries, Claude might have trouble distinguishing Dana's instructions from the data she wants analyzed. The fix is to wrap the records in XML tags: an opening tag before the first record and a matching closing tag after the last. This creates a clear separation between the parts of the prompt, so the request stands on one side of the boundary and the 20 pages stand on the other. In her template, `{sales_records}` is the variable that receives the data:

```
Analyze these sales records.

<sales_records>
{sales_records}
</sales_records>
```